A research agent that has been working for hundreds of turns carries a large history, and by default it ships all of that history to Claude on each call. If the delay before output starts has become the problem, the agent can stop resending old turns. The Claude Messages API offers a beta option in which only the opening request holds the full conversation and later requests hold the new messages alone. That option is called message threads, and long conversations gain the most from it.